Async tools are an optional way to handle a slow user-defined tool on the Claude API, that is, a tool whose schema and code come from the developer. The application answers the call with a `tool_result` block before the tool finishes, and it sends the tool's output later. Using async tools means changing the standard agentic loop, which runs each tool and returns its output while `stop_reason` is `"tool_use"`.